ES256 is the algorithm that signs an app's ID tokens in signing in with Claude (a Beta Service) unless the app is switched to RS256 in the Claude Console. This default is a known departure from OpenID Connect, whose own default is RS256. The ID token is a signed JWT that identifies the person, and the P-256 elliptic curve keys for checking ES256 signatures are in the key set at the discovery document's `jwks_uri`.